**Q: I copied `version = "~> 0.3.0"` from an example of the Anthropic provider. Is that number the one to keep?**

Treat it as a placeholder and replace it with the newest minor version listed on the Terraform Registry. Do keep a constraint of that form, because the Anthropic Terraform provider is in beta and can make breaking changes. The constraint goes in the root module's `required_providers` entry, next to the official source address:

```hcl
terraform {
  required_providers {
    anthropic = {
      source  = "anthropics/anthropic"
      version = "~> 0.3.0" # replace with the newest minor version on the Registry
    }
  }
}
```

Commit `.terraform.lock.hcl` to your repository as well. Child modules that use the provider repeat the `source` line but carry no `version`, since that setting belongs in the root.